**Edited `autoMode.environment` in Claude Code. How do I check it took effect?**

Save the settings file, then run:

```bash
claude auto-mode config
```

Look through the output to confirm that the auto mode rules now include the entries you added. Don't confuse this with `claude auto-mode defaults`, which prints the default entries. If your lines are missing, check which file holds them. The classifier that reviews tool calls in auto mode reads `autoMode` from `~/.claude/settings.json`, managed settings, and inline JSON passed through the `--settings` flag or the Agent SDK. It ignores the block in a project's `.claude/settings.json` or `.claude/settings.local.json`.